Priya runs sales operations at a furniture wholesaler. Her company keeps its business numbers in Omni, and she spends much of her day working in Claude. She wonders whether she can put her questions about the business to Claude and have them go through the model her company already has in Omni.

The Claude marketplace lists a plugin for this, called Omni Analytics. A plugin is something added to Claude, and this one's page on claude.com carries an "Add to Claude" link. The listing describes its purpose in one line: "Ask questions about your business through Omni's semantic model." The route matters for Priya, since her questions would pass through Omni's semantic model. To get started, she opens the Omni Analytics listing in the marketplace and follows "Add to Claude", which opens in a new tab.